A sales operations analyst asks a colleague in IT whether the weekly slide deck could build itself from fresh numbers. The catch is that the server running the company's .NET jobs has no Microsoft Office installed, and nobody plans to add it.

The DevExpress Office & PDF File API plugin, listed in the Claude marketplace, has a skill aimed at this: `devexpress-office-file-api-presentation`. Per the listing, it is for building .NET applications with the DevExpress Presentation API, which creates, reads, modifies and exports PowerPoint presentations programmatically without Microsoft Office. That last condition is what makes it fit the server. The IT colleague's application could read an existing deck, modify it with the week's figures and export the result, or create the presentation from scratch in code.